# Symptom and Fix: Size Limits Written Inside `Anthropic::ArrayOf` (Ruby SDK)

**Applies to:** structured outputs (stable) on the Claude API, Claude Ruby SDK. Structured outputs returns Claude's answer as JSON in a shape that you define.

**Symptom.** You want between two and four hiking trails, and you tried to attach the counts to `Anthropic::ArrayOf` itself.

**Cause.** `Anthropic::ArrayOf[T]` says what kind of element the array holds and nothing more. It does not take `min_items:` or `max_items:`.

**Background.** Every field of an `Anthropic::BaseModel` subclass is one declaration in a fixed order: `required` or `optional`, the field name as a symbol, the type, and finally any extra keywords. The keywords `doc:`, `min_items:` and `max_items:` all occupy that last position, so array limits are keywords of `required` or `optional`.

**Fix.** Close the brackets after the element type and continue with the keywords. Here `client` is an existing SDK client.

```ruby
class Trail < Anthropic::BaseModel
  required :name, String
  optional :length_km, Float
end

class TrailList < Anthropic::BaseModel
  required :trails, Anthropic::ArrayOf[Trail], min_items: 2, max_items: 4
end

message = client.messages.create(
  model: Anthropic::Model::CLAUDE_OPUS_5_6,
  max_tokens: 1024,
  messages: [{ role: "user", content: "Suggest some well-known hiking trails" }],
  output_config: { format: TrailList }
)

message.parsed_output
```

**Check the rest of the flow.**

- The class describing the whole answer, `TrailList`, is the value of `format:` inside `output_config:`.
- `model`, `max_tokens` and `messages` travel in the same `client.messages.create` call. The model is named by an SDK constant, `Anthropic::Model::CLAUDE_OPUS_5_6`; `claude-opus-5-6` is among the models that support structured outputs.
- The typed `TrailList` object comes from `message.parsed_output`.